Four diagnosis codes arrive on one authorization request, and a medical coder on the payer's review team wants to know whether they are checked one at a time and what is learned about each.

The prior-auth skill in Anthropic's anthropics/healthcare repository uses the ICD-10 MCP Connector, a tool server for diagnosis code validation that offers `icd10_validate(codes=[...])`, `icd10_get_details(code="...")` and `icd10_search_codes(...)`. The skill tells Claude to validate the whole batch in a single call first, then fetch details for each code, a step that can run in parallel. The empty lists below stand in for the request's codes:

```python
# Batch validate all codes first
icd10_validate(codes=[])

# Then get details for each code (can be done in parallel)
for code in []:
    icd10_get_details(code=code)
```

The details include descriptions, billable status and chapter info, and they are stored for matching against policy criteria.